An old bookmark leads Mei, a graduate student studying protocol design, to a Model Context Protocol (MCP) proposal that she planned to cite as the current treatment of its topic. A classmate warns her that "there's a later one that took its place," and she needs to know whether that is true.

The proposal's status will tell her. MCP's major changes are proposed in Specification Enhancement Proposals (SEPs), and the status Superseded means that a SEP has been replaced by a newer SEP.

Mei should read the status on the bookmarked SEP. If it says Superseded, her classmate is correct, and she should find the newer SEP and cite it as the replacement. In her paper she can describe the older one as superseded, which is different from Rejected, the status for SEPs that the Core Maintainers rejected.